**Q: Channel-level source on `anthropic_beta_claude_tag_slack_workspace`: what field holds the ID, and what format?**

The field is `slack_channel_id`, a read-only string that starts with `slch_`. In this data source of the Anthropic Terraform provider, the `sources` block names the settings level that each Claude Tag setting comes from. Both `sources.enabled.slack_channel` and `sources.environment_id.slack_channel` hold `slack_channel_id`, the channel's identifier.

The parent-channel level uses the same attribute name and prefix. In `sources.enabled.slack_parent_channel`, `slack_channel_id` also starts with `slch_`, but it identifies the parent channel. These `slch_` values differ from Slack's own channel identifiers, which start with `C` or `G`, such as `C0456EFGH`.